**Who decides what goes in `aud` on a Claude Managed Agents grant: Anthropic, the customer, or me?**

You do, through your metadata. In a workload authorization grant (the short-lived JWT that identifies an agent; beta and available by request), `aud` is an array with a single item: your authorization server's issuer URL, written exactly as your metadata has it. A server whose issuer is `https://auth.example.com` sees this:

```json
{
  "aud": ["https://auth.example.com"]
}
```

Keep it distinct from the customer issuer, the Anthropic URL that appears in `iss`. During verification, confirm that `aud` is exactly your server's issuer, whether it arrives as a string or as the only element of an array.